An infrastructure lead suspects that one machine in his Claude Code fleet keeps having work pulled away from it, and he has been tallying cases by hand in a spreadsheet. The Compliance API can supply the data. In the feed at `GET /v1/compliance/activities`, each `claude_code_runner_pool_session_queue_updated` activity records an admin changing a session's queue state in a self-hosted runner pool. The `session_id` field names the affected session, with values like "cse_01HX...". The optional `runner_pool_id`, such as "ccpool_01HX...", names the pool when it is known, so his script has to tolerate its absence. For entries whose `action` is `"requeued"`, the optional `excluded_runner_id` gives the runner the session was moved off, for example "ccrunner_01HX...". Counting those values per runner shows which machine admins move sessions away from most often.